**Shallow pre-warmed clones on self-hosted runners**

A shallow clone, one built with `--depth`, is the thing to check when a Claude Code self-hosted runner finds its pre-warmed clone and sessions still start slowly. With a shallow clone, a session on a branch that forked before the clone's oldest commit downloads that branch's whole history. A full clone downloads only the commits it lacks, so build pre-warmed clones without `--depth`. This applies to self-hosted environments, in public beta on Team and Enterprise plans.